**Porting a queue monitor from Python to another SDK language**

Teams that self-host workers for Claude Managed Agents (beta) often begin with a short Python check of the environment's work queue:

```python
import os

import anthropic

client = anthropic.Anthropic()

stats = client.beta.environments.work.stats(os.environ["ANTHROPIC_ENVIRONMENT_ID"])
print(f"depth={stats.depth} pending={stats.pending}")
```

Every port calls the same endpoint, `GET /v1/environments/{environment_id}/work/stats`, whose response has `"type": "work_queue_stats"` and four fields. Three things change between languages.

**The method.**

| Language | Call |
| --- | --- |
| Python, TypeScript, Ruby | `client.beta.environments.work.stats()` |
| Go, C# | `client.Beta.Environments.Work.Stats()` |
| Java, Rust | `client.beta().environments().work().stats()` |
| PHP | `$client->beta->environments->work->stats()` |
| CLI | `ant beta:environments:work stats` |

**The field names.** Go and C# capitalize all four: `Depth`, `Pending`, `OldestQueuedAt` and `WorkersPolling`. Java and PHP write the two longer ones as `oldestQueuedAt` and `workersPolling`. A liveness alert needs the polling field under its local spelling, because it counts the workers that polled within the last 30 seconds.

**The empty timestamp.** `oldest_queued_at` marks when the oldest item still in the queue was queued, whether that item is unclaimed or claimed without acknowledgment. When no such item exists, the value is `null`, which appears as `None` in Python and Rust, `nil` in Ruby, `Optional.empty()` in Java and the empty string `""` in Go. A wait-time calculation must handle this case before it does any date arithmetic. A Go port, for example, tests `OldestQueuedAt` against `""`, where the Python original would test for `None`.